**Q: My extractor makes Claude call one specific tool every time. It worked on Claude Sonnet 5 and now gives a 400 on Claude Sonnet 5.5. Typo on my side?**

Probably not. You're using forced tool use, meaning a `tool_choice` of `tool` or `any`, which obliges the model to call a tool. On Claude Sonnet 5.5, forced `tool_choice` returns a 400. It's one of that model's breaking changes for code written for Claude Sonnet 5.

Switching to Claude Opus 5.5 won't get around it: that model also returns a 400 for forced `tool_choice`, which breaks code written for Claude Opus 5 in the same way. Remove the forced setting from Claude API requests to either 5.5 model.